Which ports can a sandbox use on a public host when its traffic goes through the egress gateway of self-hosted Claude Managed Agents? It depends on how the host is listed. Written as `api.example.com:8443`, the entry admits 8443 and no other port. Written with no port, it admits 443 for `https` and 80 for `http`. Hostnames are exact in both forms. The list is `egress.allowed_hostnames` (`CMA_EGRESS__ALLOWED_HOSTNAMES`), and the server starts with it only if `egress.gateway_enabled` is `true`.